**The operator service account and the Usage and Cost Analytics API**

The operator service account is the identity that a Linked billing app in Claude Platform OAuth (beta) uses to check a customer's status and call the unlink endpoint. It shouldn't be used for the Usage and Cost Analytics API. Its federation rule grants `workspace:developer` by default, not `org:admin`. Adding `org:admin` to the account is the wrong fix, since that scope covers the whole Admin API. Use an Admin API credential, such as an Admin API key, to read usage.